`runner-scaffold.mjs` is the starter eval runner in the claude-api skill, located at `shared/evals/report/runner-scaffold.mjs` under the skill's base directory. An eval for a Claude-powered app needs input examples, a way to run the app on each one, and a way to grade each output. The scaffold leaves three functions to fill in for that work: `loadCases`, `runCase` and `gradeCase`. It is copied into the project's repo and completed there. It is the starting point only when the project has no existing runner to adapt.